**Q: I was browsing Anthropic's oncall-kit repo and found INC-2048, about orphaned agents after a spot reclaim. Did that outage really happen?**

No, INC-2048 is invented. The file is `test-fixtures/corpus/threads/INC-2048.md` in the GitHub repository `anthropics/oncall-kit`, one of the incident threads in the kit's test-fixture corpus, and its heading marks it plainly:

```
# INC-2048 — 2026-07-04 (FICTIONAL — test fixture)
```

The thread imitates a team's alert channel. An `alerts-bot` message reports `runner-orphans` firing at 15:22, and a participant named Dan Kovac writes that orphaned agents are piling up after the morning's spot reclaim, with a "reaping + teardown patch up for review." At 16:40 he reports the patch merged and the orphan count dropping. These details belong to a made-up alert thread and do not record a real incident.